A search for "message" in a pet-adoption site's repositories returns hundreds of hits across a Go matching service and a Java chat backend. The developer wants to cross off the lines that an SDK upgrade won't touch.

In the Claude SDKs for API version `2026-10-21`, `MessageParam` became a union with one type for each role, but several helpers work exactly as they did.

Go v2 keeps `NewUserMessage`, `NewAssistantMessage`, `NewBetaUserMessage`, and the `ToParam` methods of `Message` and `BetaMessage`.

Java v3 keeps `addUserMessage`, `addAssistantMessage`, and `addSystemMessage` when called with a `String`, `addMessage` with a `Message` or a `MessageParam`, `Message.toParam()`, and `role()` for reading a message.

What remains deserves a closer look. Go struct literals that set `Role` and `NewBetaSystemMessage` calls need edits, as do Java's `MessageParam.builder()` and the builder methods that take a list of content blocks.